**Q: I keep seeing people contrast "workflows" with "agents" when building on Claude. Is there a lesson that compares them and shows the common patterns?**

The "Agents and workflows" module of the Claude Academy course "Building with the Claude API" has a lesson titled Workflows vs agents. Before that comparison, it devotes one lesson each to three kinds of workflow: Parallelization workflows, Chaining workflows and Routing workflows. On the agent side, the lessons are Agents and tools and Environment inspection. The module finishes with "Quiz on Agents and Workflows", and it is the last module before the course's Final Assessment.